Rosa, an engineering lead, is about to dial in to a conference call sponsored by the Model Context Protocol (MCP) project. Several attendees work at firms that do not compete with hers today but easily could next year. She is unsure whether a phone call counts as a meeting with conduct rules.

It does. The MCP Antitrust Policy defines "Project Meetings" as project-related or sponsored meetings, conference calls or other forums, and participants must follow its conduct rules in all of them. The reason is that meetings among actual or potential competitors carry a risk that people improperly disclose or discuss information in violation of antitrust laws, or otherwise act in an anti-competitive manner. Potential competitors are named explicitly, so the risk that the rules address is present on Rosa's call.